The Messages API is the single API named as supporting the Claude memory tool. Its status there is Available, and its model coverage is all models. Through the memory tool, Claude stores what it learns in files under `/memories` and reads them back in later conversations, while the developer's application performs the actual file operations. No other API on Claude Platform appears with a support status for this tool.